A game studio's build engineer has a shell script that asks Claude to draft patch notes from the terminal. The script now has to switch on two experimental features for one call, and it assembles its arguments in a loop.

The Claude Platform CLI enables betas, the Claude API's experimental features, through its `--beta` flag. It accepts several in either of two forms. One flag can hold all the names with commas between them:

```
--beta feature1,feature2
```

The flag can also be repeated, once for each name:

```
--beta feature1 --beta feature2
```

The repeated form suits his loop, since each pass appends one flag and one name. He swaps `feature1` and `feature2` for the exact beta names given in each feature's documentation.